**`ServiceAccounts.List` and `ServiceAccounts.Archive` (Anthropic Go SDK)**

`client.Organization.ServiceAccounts.List` in the Anthropic Go SDK calls GET /v1/organizations/service_accounts with an `anthropic.OrganizationServiceAccountListParams` query. Its return type is `*pagination.PageCursor[anthropic.ServiceAccount]`. `client.Organization.ServiceAccounts.Archive` takes a context and a service account ID, calls POST /v1/organizations/service_accounts/{service_account_id}/archive, and returns a `*anthropic.ServiceAccount`. Both also return an error value.

```go
client.Organization.ServiceAccounts.List(ctx context.Context, query anthropic.OrganizationServiceAccountListParams) (*pagination.PageCursor[anthropic.ServiceAccount], error)
client.Organization.ServiceAccounts.Archive(ctx context.Context, serviceAccountID string) (*anthropic.ServiceAccount, error)
```